Two administrators at a hospital supply company, Helen and Marco, both edit the network ranges allowed for their Claude organization. Helen worries that her script could read the list, add a branch office, and write everything back, wiping out a range Marco added a minute earlier. For now they message each other before every change.

The IP Allowlist API has a safeguard for this. The response from `GET /v1/organizations/ip_allowlist` includes `ip_ranges_version`, an opaque string that identifies the version of `ip_ranges` she read:

```json
"ip_ranges_version": "308c1d686d21b8f5ba8ad995ce27a5c68ffb2278b0979e6446406b4fdb02a5ae"
```

Helen keeps that value and sends it with her replace of the allowlist, so the replace cannot overwrite a change made since her read. Because the string is opaque, her script should pass it along without interpreting it. The API is in beta and requires the header `anthropic-beta: admin-ip-allowlist-2026-10-22`.